Three connections are on the whiteboard for a film festival's submissions agent: the team's Linear workspace, an in-house tool server that lists screening rooms, and a command-line uploader that reads its key from the shell environment. The developer wants one place to keep all three secrets.

A vault in Claude Managed Agents covers them. It is a credential store that Anthropic manages, and it accepts three credential types:

| Type | Used for | Keyed by |
|---|---|---|
| `mcp_oauth` | MCP (Model Context Protocol) servers | `mcp_server_url` |
| `static_bearer` | MCP servers | `mcp_server_url` |
| `environment_variable` | Services that read a secret from an environment variable | `secret_name` |

Linear and the screening-room server each get an MCP credential, identified by the server's URL. The uploader gets an `environment_variable` credential whose `secret_name` is the variable's name, a type that self-hosted sandboxes do not support yet. The vault is attached through `vault_ids` at session creation.